Capping a Claude Managed Agents session at five dollars does not call for a client loop that watches `session.usage` totals and interrupts the agent once a threshold is passed. The platform has its own gate, evaluated before each model request, which pauses work when consumed list cost has reached the limit. A developer turns that gate on by giving the session a budget. The amount is counted in cents, so a $5 limit is written as "500".